Inquiry complexity shapes both efficiency goals for a Claude customer support chatbot, so a team should read them with its own mix of questions in mind. One goal is for the bot to handle, typically, 70–80 percent of inquiries successfully with no human stepping in, a share known as the deflection rate. The other is for the bot to resolve inquiries faster on average than human agents generally do, which is measured as average handle time (AHT).